Ben, a backend developer, has Claude Code start his Python app many times a day with a variable set in front of the command. He works with the sandbox on and was tired of approving that same kind of command again and again.

Sandbox auto-allow, which lets commands run without a permission prompt, was improved for this case in Claude Code 2.1.292 (October 6, 2026). An interpreter command with an environment variable prefix began running unprompted, as in:

```bash
FOO=bar python3 app.py
```

The improvement came with a condition: strict sandbox mode has to be set in user settings, managed settings, or settings passed with `--settings`. If Ben still sees prompts for such commands, he checks that strict sandbox mode is set in one of those three places and that `claude --version` shows 2.1.292 or later.